Omar administers build machines that install Python packages from his company's own package index. Looking over the Anthropic SDK for Python, he sees that it carries someone else's library inside its source tree and asks why it does not simply list that library as a dependency.

The library is httpx-aiohttp, which provides the aiohttp-backed transport behind the SDK's `DefaultAioHttpClient`. The SDK vendors it, keeping a copy of the code in `src/anthropic/_vendor/httpx_aiohttp/`, rather than depending on the package. The reason given in that directory's `NOTICE.md` is that the SDK's `aiohttp` extra should resolve from any package index.

An extra is a named set of optional dependencies of a Python package, and resolving it means that the installer finds everything it needs. Because the httpx-aiohttp code is part of the SDK, the extra does not need the separate httpx-aiohttp package.